The Zoom plugin's upgrade checklist for the Flutter Video SDK ends with its fifth step: "Re-run smoke tests for chat/share/recording/transcription if used." Four features are named, which are chat, share, recording and transcription, and the step is conditional on the app using them. The checklist is part of the Version Drift troubleshooting page in the partner-built plugin, kept in the GitHub repository anthropics/knowledge-work-plugins.